The `auth status` subcommand of `ant`, the Claude Platform CLI, is the tool for diagnosing why a workload picked the wrong credential or the wrong workspace.

```bash
ant auth status
```

Its output marks certain rows with `(active)`, and those rows identify the credential source and the workspace that won. The command only reports status and performs no health check, so scripts should not depend on its exit status.